The access list on a private key file decides whether the OpenSSH `ssh` client on Windows uses the key for a Claude Desktop SSH remote session. `ssh` ignores the file if any account besides the user, SYSTEM, or Administrators can read it. Once a sign-in fails for this reason, Claude Desktop tightens the access list where it can and then connects again. Both versions of the list, before and after, are written to `ssh.log`.